Whether work runs in the background or the foreground depends, since Claude Code 2.1.302, on who starts the subagent. If a subagent makes Agent calls of its own in VS Code, the desktop app, the Agent SDK or `claude -p`, the foreground is the default. If the main conversation starts them in the desktop app or VS Code, Claude no longer picks, and the terminal's rule applies: the main conversation's subagents always go to the background.